**Claude "advisor" pattern: does the advisor model run the task?**

No. In the executor-advisor pattern, the executor is the model that carries out the task. The advisor is a second model, and it gets involved when the executor reaches a hard decision and escalates it.

Picture a coding agent working through a list of changes. The executor makes the edits itself, and when it meets a difficult design choice, it passes that question to the advisor.

Executor-advisor is one of two common multimodel patterns on Claude Platform, which pair a lower-cost Claude model with a frontier model so that most tokens are billed at the lower rate. The other pattern is an orchestrator that delegates bulk work to lower-cost workers.